When an official Model Context Protocol (MCP) SDK moves up a tier or is relegated, the decision comes from consensus within one group. Rewriting the criteria that define the tiers is a different kind of decision, because after consensus is reached the Core Maintainers must also approve the change. The group holding this role is the MCP SDK Working Group, which runs the SDK Tiering System. Advancement requests go to it for review, relegation criteria are applied by it, and the published list of tier assignments is kept by it.